**What does the day-to-day loop with `ant apply` look like?**

*I'm new to the `ant` CLI for the Claude API. What are the steps, and how do I change an agent's prompt later without getting a second agent?*

There are four steps with `ant apply` (CLI version 1.30.0 or later). Write a file describing each resource, run `ant apply`, approve the plan that it displays, and commit the `claude-lock.json` file that it writes. That lockfile links each file to the resource created from it.

Later changes reuse the loop. Edit the agent's file and run `ant apply` once more. This time the plan lists an update for that file where the first run listed a create, so the existing agent is modified and no duplicate appears.